The ib-check-deck skill's IB Terminology Reference, in the pitch-agent plugin of Anthropic's anthropics/financial-services repository, lists preferred phrasings for market position in investment banking (IB) materials. The three templates are "#X player in [specific segment]", "Leading provider of [specific offering]" and "Differentiated positioning through [specific attribute]". Each one has a bracketed slot for a specific segment, offering or attribute.